**What happens when a Claude Managed Agents session runs so long that the conversation nearly fills the context? We have a refactoring job that makes a huge number of tool calls, and I'm worried it will simply stop.**

Managed Agents handles that case with context compaction, which is built into sessions. As a session gets close to the maximum context, the API condenses the session's history on its own so that the interaction can keep going.

For your refactoring job, this means the accumulated messages and tool activity are condensed once the limit approaches, and the agent carries on from the condensed history. The trigger is automatic, so your application does not have to detect the approaching limit or request the compaction.